**Q: New here. List Slack Channels returned an entry that isn't a channel at all, just four colleagues chatting privately with Claude. Bug?**

No, that's expected. It's a Slack group direct message, and the Claude Tag API (beta, available to Claude Enterprise organizations only) sets one up like a channel when Claude is used in it. From then on it has an ID, appears in lists, and can be read. You can't spot it by inspection, because its Slack ID has the same form as a channel's and no field flags it. The giveaway comes when a change is rejected: the error message identifies the conversation as a group direct message.